Progress-update `thinking` blocks are how Claude Fable 5.2 returns the updates it writes between tool calls. Each update says what the model found and what it is doing next. At the default `thinking.display` value of `"omitted"`, the text of these blocks is empty. As a result, a client that renders only `text` blocks can look silent through a long agentic turn.